`ai-visibility-setup` is the skill in Atlan's AEO Skills plugin (Claude marketplace) that sets up AI visibility tracking. The setup consists of a watchlist of pages and questions, reminders and a schedule. Search Console or GA4 data can be included as well, but that data is optional. The skill is meant for users who want to monitor AI search or add search data.